**Q: Am I right that a Claude Code plugin can run a setup script when a session begins, so project settings get picked up automatically?**

You are. The Context Loading pattern in "Common Hook Patterns", a reference in the hook-development skill of Anthropic's plugin-dev plugin, loads project-specific context at session start. It uses the `SessionStart` event with matcher `"*"` and a command-type hook, that is, a hook whose `"command"` string holds a shell command. Here the command is `bash ${CLAUDE_PLUGIN_ROOT}/scripts/load-context.sh`. The reference gives the pattern's purpose as automatically detecting and configuring project-specific settings.

```json
{
  "SessionStart": [
    {
      "matcher": "*",
      "hooks": [
        {
          "type": "command",
          "command": "bash ${CLAUDE_PLUGIN_ROOT}/scripts/load-context.sh"
        }
      ]
    }
  ]
}
```